An amateur-astronomy observing assistant on Claude Opus 5.6 prints today's date in its system prompt so Claude can reason about what is visible. Stargazing sessions routinely cross midnight, and that is when requests start failing. The new date alters `system`, which belongs to the prefix (the content before a thinking block) of all the thinking already in the conversation. That thinking becomes invalid under the prefix check, and the next request can fail.

On models with preserved thinking, values that shift during a conversation, such as the date or a mode, should be stated in the newest turn. The assistant keeps the system prompt as first built, old date included, and adds a message at the end saying the date has changed. A switch from "naked eye" to "telescope" mode is announced the same way.